`MAX_TOTAL_SUBTASKS` limits how many subtasks the model may queue in a single Workflow call in the Claude API's Python orchestration mode example, where the Workflow tool launches parallel subagents.

```python
subtasks = all_subtasks[:MAX_TOTAL_SUBTASKS]
```

The slice applies call by call and keeps no running total, so it does not amount to a session budget. A harness for real workloads typically adds a count of all subagents started since the session began and declines any launch past a hard cap. That check stops a runaway plan from consuming the whole quota.